**On-device features powered by the Foundation Models framework**

Apple's Foundation Models framework already powered a range of on-device features when Anthropic announced Claude support for it on June 8, 2026. Anthropic's examples were journaling apps that surface personalized prompts, document apps that summarize contracts, and learning apps that explain a concept at a student's level. Anthropic said that adding Claude, through its new Swift package, extends each of those patterns.